Anthropic's comps-analysis skill, found in the market-researcher plugin of the financial-services repository, gives Claude three formatting instructions for building a comparable company spreadsheet. Headers use absolute references, which stay fixed to one cell; the skill's example is `$C$6`, which locks the header row. Percentages are formatted as percentages, not as decimals. Conditional formatting is added so that outliers are highlighted automatically, and among its tips the skill suggests color-coding values more than 2 standard deviations out.